Coaches in a youth soccer league get answers from an assistant that reads three items together: the league rules as typed text, a PDF of field maps and directions, and a fixture list split into one entry per match. The "show me where" button works for the rules and does nothing for the other two, because it always looks for character positions.

Claude API citations describe a location differently for each kind of document, and the citation's `type` says which fields to read:

| `type` | Document | Fields |
| --- | --- | --- |
| `char_location` | Plain text | `start_char_index`, `end_char_index` |
| `page_location` | PDF | `start_page_number`, `end_page_number` |
| `content_block_location` | Custom content (a list of blocks the developer supplies) | `start_block_index`, `end_block_index` |

A single Messages API response can contain all three types, so the button has to check `type` on each citation instead of once per answer.